**Does browser use escape the weaknesses of computer use?**

*We tried Claude's computer use tool and dealt with slowness and the occasional misread screenshot. Since the browser tool can read page structure, I figure those issues, and prompt injection, are behind us once we switch. Right?*

No. The general agent limitations of the computer use tool carry over to the browser use tool (`browser_toolset_20260801`). Three are named: latency, vision accuracy, and prompt-injection risks. The browser tool does add access to page structure such as the accessibility tree, but it also uses screenshots and viewport coordinates, so vision accuracy still matters. Prompt injection stays relevant because the tool reads live webpages: everything a page supplies is untrusted input, and the actions taken can have real effects. Plan for all three when you migrate.